**Keeping a rejected prompt out of the Claude Code block message**

When a hook in Claude Code rejects a submitted prompt, the user is shown a message that closes with `Original prompt:` and a copy of what was sent. To drop that copy, the `UserPromptSubmit` hook prints JSON containing `"suppressOriginalPrompt": true` within `hookSpecificOutput`. Both blocking routes honor the setting: returning `decision: "block"` and ending with exit code 2. Local files, including the session transcript and the prompt history, may hold the prompt either way.

```json
{
  "hookSpecificOutput": {
    "hookEventName": "UserPromptSubmit",
    "suppressOriginalPrompt": true
  }
}
```